"If I start the slow job first, what happens to the edits I asked for next?" Tomasz, a freelance developer, put this question to a colleague after connecting Claude Code to an MCP server, a server that offers tools Claude can call.

The answer depends on how the server handles the call. When an MCP server runs a tool call as a task, three things follow in Claude Code. First, the call is moved to the background right away. Second, Claude keeps working, so Tomasz's edits can proceed while the job is still running. Third, the result comes back to Claude when the job ends. This behavior is part of MCP tasks, which Anthropic announced as a public beta for the Claude Code terminal on Nov 6, 2026.